The `cold-start-interview` skill belongs to the `regulatory-legal` plugin (the Regulatory Counsel Plugin) in the GitHub repository anthropics/claude-for-legal. It does three setup jobs: it builds the user's watchlist of regulators, indexes the user's policy library, and learns the user's materiality threshold, meaning what counts as "material" for that user. The skill gives its reason as follows: "Every regulator publishes constantly. Most of it doesn't matter to you." Knowing which regulators to watch and what is material lets the plugin's monitor surface signal instead of noise.